The Claude Academy AI-native SDLC (software development lifecycle) playbook lists the topics a platform team needs for setting up controls, in roughly the order of rollout:

1. Setting up Claude Code for the organization
2. Settings and precedence
3. Server-managed settings
4. Permissions
5. Sandboxing
6. Hooks
7. Skills
8. Plugins and private marketplaces
9. Managed MCP
10. Enterprise deployment
11. Enterprise network configuration
12. Monitoring (OpenTelemetry) and the analytics dashboard
13. The Compliance API
14. The security model

The sequence is approximate, and organization setup is the recommended starting point.